Before any wallet is created in Tres Finance, the user sees a preview in an editable HTML table and has to confirm; only then does batch creation run through the TRES MCP API. Ahead of the preview come three stages: choosing the wallet type, gathering the input and validating it. When exchanges are being added, credential collection sits between the preview and the confirmation. This ordering is laid out for Claude by the tres-wallets-upload skill in the TRES Finance plugin for Claude Code.